A finance analyst at a logistics firm wants to chart how much the company's developers have been calling Claude's Messages API over the past weeks. She needs numbers grouped by time period, not a log of single requests.

The Claude API's beta Organization endpoints include Get Messages Usage Report, which answers this with a `GET` request:

```
GET /v1/organizations/usage_report/messages
```

The response is a report of the organization's Messages API usage, aggregated into time buckets, meaning that usage is summed per interval. That shape suits a chart with time on one axis. Before she builds anything long-lived on it, she should know that Anthropic's API reference labels this endpoint Legacy. The report describes her organization as a whole, since it sits under the `/v1/organizations` path.